**Review skills in the Commercial Counsel plugin**

The Commercial Counsel plugin in Anthropic's claude-for-legal repository has three review skills. vendor-agreement-review performs a full playbook-vs-contract deviation analysis with redlines. nda-review gives fast GREEN/YELLOW/RED triage so legal only reads the NDAs that need it. saas-msa-review is a subscription-specific overlay covering auto-renewal, price escalation, data exit and SLAs. A related skill, stakeholder-summary, produces a two-paragraph business translation of a legal review.